Two processes may edit the same text document (a memory) in a Claude Managed Agents (beta) memory store, and the second should not overwrite text that changed after it was read. The update request can state the SHA-256 content hash it expects, and a mismatch produces `409` with `memory_precondition_failed_error`. The optional field for this is `precondition`. Only UpdateMemory takes it; DeleteMemory has its own optional `expected_content_sha256` instead.

```json
{"type": "content_sha256", "content_sha256": "..."}
```